**Q: Skills seem to overlap with registries, agents, and progressive disclosure. Which other MCP groups does the skills working group deal with, and on what?**

The Skills Over MCP Working Group lists three related groups in the Model Context Protocol (MCP) community, each tied to particular topics:

- **Registry WG**: discovery and distribution of skills, plus registry schema changes.
- **Agents IG**: skill activation and how agents consume server metadata.
- **Progressive Disclosure WG**: progressive disclosure patterns.

This coordination falls under the cross-cutting concerns in the skills group's scope. With the Registry WG there is a firm boundary: that group owns the registry schema, so the Skills Over MCP Working Group contributes requirements but doesn't make schema decisions.